When one of an owner's connected tools is down, the recurring report pack goes out anyway. Claude's instruction is to deliver what is available and name the gap that the failed connector left, rather than drop the delivery. This appears as "Do not skip a run because a connector failed" in report-pack, the recurring-report skill of Anthropic's Small Business plugin.